**Q: I've been coding charts for years, but I just came back after a long break. A colleague told me unspecified depression isn't F32.9 anymore. Is she right?**

She is right, according to the icd10-cm-skill, the diagnosis-coding skill in the healthcare plugin of Anthropic's anthropics/healthcare repository. The skill states that "depression, unspecified" has been F32.A, not F32.9, in ICD-10-CM since 2022. It uses this change as its example of how memory of common codes goes stale, given that code sets change every October. The example supports the skill's rule that Claude looks up every diagnosis with the ICD-10 Codes connector, which has the current code set, even when Claude is sure it already knows the code.